**Q: I searched for a `:master` scope for Zoom meeting transcripts and found nothing. Am I correct that none is listed?**

You are correct, at least according to the granular OAuth scopes reference in the partner-built Zoom plugin from Anthropic's knowledge-work-plugins repository. Its two transcript endpoints each show a base scope and an `:admin` variant only.

"Get a meeting transcript" is paired with `cloud_recording:read:meeting_transcript` and `cloud_recording:read:meeting_transcript:admin`. "Delete a meeting or webinar transcript" is paired with `cloud_recording:delete:meeting_transcript` and `cloud_recording:delete:meeting_transcript:admin`. This sets them apart from the other Cloud Recording endpoints in the same table, which do list a `:master` form.